One command sometimes needs hosts beyond those in the configured allow list of the Anthropic Sandbox Runtime. The extra hosts can be tied to that invocation's `commandId` for the duration of its run, written and validated exactly like `network.allowedDomains` entries. The id needs at least 22 characters and must be unguessable; `randomBytes(16).toString('base64url')` yields 128 random bits at that length. A shorter id or a bad entry raises an exception from the method that does this, `registerCommandNetworkLists`.

```typescript
const commandId = randomBytes(16).toString('base64url')
const wrapped = await SandboxManager.wrapWithSandbox(
  command,
  undefined,
  undefined,
  undefined,
  { commandId },
)
SandboxManager.registerCommandNetworkLists(commandId, {
  allowedDomains: ['registry.example.org', '*.cdn.example.org:443'],
})
```